Free text is still free text when it arrives inside a schema. If a product asks Claude for a structured response but one field can hold whatever Claude writes, that field places no limit on output. To restrict what end customers see, a non-promptable Claude offering has Claude return lookup values like product IDs instead. For this reason, an open text field in a structured outputs schema doesn't qualify as a guardrail.